**Sending an OAuth client secret by Basic auth or in the POST body**

A token endpoint can receive the OAuth client secret through HTTP Basic authentication or in the POST body. For the `anthropic_beta_vault_credential` resource, the Anthropic Terraform provider covers these with `client_secret_basic` and `client_secret_post` respectively, both under `token_endpoint_auth`, and both deliver the secret to `token_endpoint`. The secret is the sensitive, write-only `client_secret_wo` in either block. Since Terraform keeps no copy of it, rotating the secret in place also requires a new `client_secret_wo_version`.

```terraform
token_endpoint_auth = {
  client_secret_post = {
    client_secret_wo         = "new_example_client_secret"
    client_secret_wo_version = 2 # was 1
  }
}
```